**Q: Claude Code permissions: the place to read up is the settings.json docs, right?**

Yes. Anthropic's guide "Using CLAUDE.md files: Customizing Claude Code for your codebase," dated November 25, 2025, directs readers who want more information on setting permissions for Claude Code to the settings.json documentation at code.claude.com. The guide itself concentrates on CLAUDE.md, the file that gives Claude persistent context about a project, such as its architecture, its workflows and its development tools. The pointer to permissions comes right after the guide's advice on describing custom tools and MCP (Model Context Protocol) servers in CLAUDE.md, and for that topic it names the settings.json documentation as the place to look.